After an update, the live preview in a real estate listing editor stopped filling in field by field. The only change was that requests to `claude-opus-5-6` now ask for the final reply in a JSON output format, the structured outputs option for validated JSON responses. The editor's tools were already marked `strict: true`, so their inputs follow a JSON Schema.

That change explains the symptom. On the Claude API, a streamed strict tool call can arrive one parameter at a time or whole when the call ends. Requests with a JSON output format get the whole call at the end, and so do requests governed by Inference hooks. These two are examples, not a complete list, so the editor shouldn't predict the pattern from request settings alone. Its stream handler needs to accept both, starting the preview whenever the `tool_use` block begins.